A used-bookstore site built in PHP has Claude check stock through a tool. To steer things mid-conversation, its developer keeps a separate array of messages and settings and is unsure which copy the next request really uses.

The Claude PHP SDK's tool runner (beta) holds that state itself and offers three methods for it. `getParams()` reads the state, while `setMessagesParams()` and `pushMessages()` modify it:

```php
$current = $runner->getParams()['maxTokens'];
$runner->setMessagesParams(['maxTokens' => $current * 2]);
```

By default, the runner appends the assistant message and tool results after each tool-call turn. Calling either setter inside the loop tells it to skip that automatic append, and the conversation continues from the modified state. A turn that should count then needs its assistant message and tool result added by the developer's code. Setters should be called conditionally, so the loop can still exit when there are no tool calls.